**The Idea stage in Anthropic's Founder's Playbook**

Anthropic's guide "The Founder's Playbook: Building an AI-Native Startup" treats the Idea stage as a period of investigation that precedes construction. It argues that succeeding as a startup in 2026 takes the discipline of not building until the evidence justifies it. Four kinds of work fill the stage: research, customer discovery, competitive analysis and honest evaluation of disconfirming evidence. All four come before the founder asks Claude Code, Anthropic's agentic coding environment, to generate the first line of production code.

The guide calls the founder's main goal in this stage research-oriented validation. The term covers two claims that need solid evidence before resources go into building: that a real problem exists, and that the proposed solution effectively addresses it.

In practice the founder works through a series of questions, in roughly this order:

1. Is the problem real, specific and frequent enough to build around?
2. Who exactly has it, and do those people make up a market?
3. Is anyone else solving it, and if they are, how and how well?
4. What would a solution have to do to solve the problem, and does the founder's idea do that?

The answers add up to one ultimate question, which the guide words as "Is this worth building?"

The stage ends when the founder finds problem-solution fit. In the guide's definition, that means qualitative evidence, drawn primarily from real human conversations, that the founder is solving a real problem for real people. The order matters to the definition: the evidence is established first, and the thing that solves the problem is built afterward.